**We've been on M3 for years and I know its searches can cut off without warning. How does Claude for Manufacturing avoid working from a partial list?**

The plugin's ERP connector file says Infor M3 searches stop at about 30 rows and give no notice of it. Whenever a call returns 30 or more rows, the skills are told to assume more rows exist. They narrow the filter by date, item or status, and pull again, repeating until a page returns fewer rows. The skills also have to disclose it: when a data source was pulled in slices this way, the data quality report says so.